Priya joins a team that forked a conference demo. She sees two branches with unfamiliar names and cannot tell where the tooling lives, where the generated app lands, or which model ran.

The Key Config table in the CLAUDE.md of Anthropic's riv2025-long-horizon-coding-agent-demo answers her questions for the state as of 2026-02-26. The working branch `kb/improved-harness` held the harness code, and the `agent-runtime` branch received the app that the agent generated. The model was `us.anthropic.claude-opus-4-6-v1`, the region was `us-east-1`, and the execution role, which the container runs as, was `claude-code-agentcore-role`. These values describe the demo's own setup on that date. The repository was built for AWS re:Invent 2025 and has since been archived, so it receives no further updates.